A copy of a self-hosted Claude Managed Agents session's `/workspace` files needs verification once it is made. Two checks apply to an archive created with `tar`: the copy finished without printing an error, and the expected files appear in the archive's listing. The command that produces that listing is `tar -tf`. Extraction then belongs in a folder with nothing else in it.